Diego configured four custom rows for Claude Code's `/model` picker, yet only three appear, and the one he wrote first sits grayed out at the bottom.

This is how Claude Code handles the `modelPicker` setting (v2.1.242 or later), which lists the picker's models. Before showing the picker, it checks each row against the session. A row that it can't serve, such as a retired model or one the organization has no access to, is dropped. A row that it can't parse is also dropped, and the rest are kept. A row that can't be selected yet is grayed out, shown with the reason, and moved to the bottom.

Diego should read the reason on the gray row, then check the missing one for a retired model, missing access or malformed fields. If no row survives, Claude Code keeps the built-in lineup, filtered by the `availableModels` allowlist as usual.